Two MCP servers, one older and one freshly rewritten, are on Nadia's desk. When she opens each in the MCP Inspector's graphical web client, the tabs are not the same, and she suspects a broken setup on her machine.

A difference in protocol era is the thing to check. The MCP Inspector, the reference tool for testing and debugging MCP servers, operates in two eras: legacy and modern, where modern means 2026-07-28. Every one of its tabs changes between the two, so a legacy connection and a modern connection are expected to differ throughout the interface.

The era is negotiated for a connection, and that negotiation lives in the shared core. Switching from the web client (`npx @modelcontextprotocol/inspector`) to `--cli` or `--tui` gives the same negotiation, so Nadia should establish which era each server connected under before comparing the two tab by tab.